Test connection, the check for GitHub Enterprise in admin settings, was improved for Claude Code cloud sessions in version 2.1.314 (October 30, 2026). Besides its existing test, it began connecting in the way that cloud sessions themselves connect. When that second test failed, it showed the administrator a warning.